**`strict_mcp_config` and `setting_sources`**

`strict_mcp_config=True` and `setting_sources=[]` are two isolation options that the Claude Cookbook's scheduled repository reviewer sets in `ClaudeAgentOptions` (Claude Agent SDK for Python). The first limits the session to the MCP servers declared in the configuration itself, which for this reviewer is none, so servers configured on the machine or account do not attach. The second keeps the run off the machine's filesystem settings, which makes a review behave identically on a laptop and on the box running the cron job.

```python
strict_mcp_config=True,
setting_sources=[],
```